**Q: Could someone paste a complete curl command for updating a managed agent on Claude Platform on AWS? I keep missing a piece.**

This Update Agent call (Claude Managed Agents, beta) changes the agent's description:

```bash
curl https://aws-external-anthropic.$AWS_REGION.api.aws/v1/agents/$AGENT_ID \
    -H 'Content-Type: application/json' \
    -H 'anthropic-version: 2026-10-21' \
    -H 'anthropic-beta: managed-agents-2026-04-01' \
    --aws-sigv4 "aws:amz:$AWS_REGION:aws-external-anthropic" \
    --user "$AWS_ACCESS_KEY_ID:$AWS_SECRET_ACCESS_KEY" \
    -H "x-amz-security-token: $AWS_SESSION_TOKEN" \
    -H "anthropic-workspace-id: $ANTHROPIC_AWS_WORKSPACE_ID" \
    -d '{"description": "updated", "version": 1}'
```

Check that all six variables are set: the region, agent ID, access key ID, secret access key, session token and workspace ID. Replace `1` with the agent's current version, taken from a create or retrieve response, because a mismatch makes the request fail. Body fields you omit, such as `system`, keep their existing values.